**Q: I heard the Anthropic SDKs include a "poller" for self-hosted sandboxes. Does it start the containers for me, and which languages have it?**

It doesn't start anything. In Claude Managed Agents (beta), the SDK poller polls the environment's work queue and gives your code each claimed session. Launching a sandbox for that session is up to you. It is the alternative to `ant beta:worker poll --on-work` for teams that want their own code to claim work.

Three SDKs provide it:

- Python: `client.beta.environments.work.poller()`
- TypeScript: `new WorkPoller()`
- Go: `environments.NewWorkPoller()`

Since your code sits between the claim and the worker, you also forward each work item's secret, and only into the sandbox serving that session.